**Email to the cloud platform team: access for three deployments**

Subject: secret manager permissions for self-hosted Claude Managed Agents

Hello,

We are running three self-hosted Managed Agents servers, one in each cloud, and each will keep its vault credential secrets in that cloud's secret manager. Each server needs one identity, confined to the name prefix that we reserved for it. The `iam/` directory of the release archive has a file for each secret manager, and I've attached the three that apply. The fourth, `hashicorp-vault-policy.hcl`, is for HashiCorp Vault and follows the same steps as the AWS file.

**AWS.** Please replace the placeholders in `aws-secrets-manager-policy.json` and attach the policy to the identity that the server runs as. Our settings:

```yaml
secret_store:
  type: aws_secrets_manager
  region: us-east-1
  prefix: cma-server/prod/
```

**Google Cloud.** Please run the commands in the comments of `gcp-secret-manager-role.yaml`. Send us the project ID as well, because `project` takes the ID and not the project number:

```yaml
secret_store:
  type: gcp_secret_manager
  project: my-project
  prefix: cma-server-prod--
```

On both of these clouds, the server authenticates as it does for inference.

**Azure.** Here we need a dedicated key vault that uses Azure role-based access control. An Azure role covers the entire key vault, so the prefix doesn't confine the identity. The role definition is in `azure-key-vault-role.json`, and the server authenticates with Microsoft Entra ID, as it does for Microsoft Foundry:

```yaml
secret_store:
  type: azure_key_vault
  vault_url: https://my-vault.vault.azure.net
  prefix: cma-server-prod--
```

Thanks,
Tomás